Elena administers the cloud setup for a security group that uses Claude Platform on Google Cloud across seven projects. She has been asked to enroll the group in Anthropic's Cyber Verification Program (CVP), which gives verified security professionals fewer interruptions from Claude's cyber safeguards. She wonders how Anthropic will know she controls those projects and whether seven is too many.

When she signs in to the Verification Portal with her Anthropic account to apply with a cloud account, the portal prompts her to link her cloud service provider account with a CLI (command-line) command. That step verifies that she is an admin, so it suits Elena rather than a teammate without admin rights. Up to 10 GCP projects or AWS accounts can be linked, so all seven projects fit. She then opens Programs, chooses "Cyber Verification Program," clicks "Apply," and completes and submits the application.